**Can we block the Ubuntu update hosts without breaking tasks in Claude Desktop on 3P?**

Tasks keep working if you do. What changes is how the virtual machine that runs their shell commands gets operating system updates. Normally, in Claude Desktop on third-party (3P), it checks for security updates about once a day while running, at `archive.ubuntu.com` and `security.ubuntu.com` on x64 devices or at `ports.ubuntu.com` on Arm devices.

Once the firewall blocks those hosts, its operating system receives updates only when a Claude Desktop update includes a new version of the virtual machine. The requests connect directly from the device, bypassing your proxy, and `allowedEgressHosts` has no effect on them.